**I'm starting a fresh spend dashboard for our Claude Console org. `/v1/organizations/cost_report` is still the recommended way to do this, right?**

Not for new work. That endpoint belongs to the Usage and Cost API, along with `/v1/organizations/usage_report/messages`, and that API is now legacy. It remains supported for Claude Console organizations, but Anthropic directs new integrations to the Usage and Cost Analytics API. The Analytics API is in beta, and it reports usage and cost with more dimensions for grouping and filtering than the legacy API has. Since your dashboard is new, build it on the Usage and Cost Analytics API.